**Which commands suit backgrounding in Claude Code**

A pytest or jest run, a webpack, vite or make build, or an npm, yarn or pnpm command can take a while. A development server or a docker or terraform process also keeps running for some time. These test runners, build tools, package managers, servers and long-running processes are the commands people commonly move out of the foreground in Claude Code so they can keep prompting in the meantime. The feature that does this is background Bash commands.